**Q: If people outside the data team start building their own workflows in Claude with Prophecy DataGPT, what keeps it from turning into a free-for-all?**

Prophecy says DataGPT keeps business-built data work governed, and it names three ways. The work is traceable to its source, it is separated by team, and access is granted by invite or by domain. Prophecy presents these controls as benefits of the Claude plugin for data teams and IT. The company also says those teams review and approve AI-built workflows, which are backed by open code in Git.